The HTTP call `DELETE /v1/messages/batches/{batch_id}` removes one message batch from Claude's Message Batches API. A message batch is a set of Messages requests submitted together and processed asynchronously, and `{batch_id}` in the path stands for the batch being removed.

```
DELETE /v1/messages/batches/{batch_id}
```

The call can be made whenever processing of the batch is over. A batch that is still running needs one more step: cancel it, and delete it afterward. Cancellation might not take effect immediately.